**Q: New to Claude Platform here. If I let Claude read webpages with the web fetch tool, does that feature qualify for zero data retention?**

The web fetch tool is eligible for zero data retention (ZDR), with restrictions that apply to Covered Models. This status covers requests to the Messages API endpoint `/v1/messages` that include the `web_fetch` tool.

Your choice of tool version matters as well. `web_fetch_20260209` and later versions use dynamic filtering, in which Claude runs code to filter fetched content, and for that reason they are not eligible for Legacy ZDR or EFS ZDR by default. Setting `"allowed_callers": ["direct"]` on the tool turns dynamic filtering off. Website publishers might also retain request data under their own policies.